**Is there a plugin that lets Claude search the web through Exa? What does it actually do?**

Yes. Exa Deep Research is a plugin listed in the Claude marketplace at claude.com/marketplace/plugins/exa. It offers three kinds of capability built on Exa AI: web search, fetching and extracting the content of pages, and multi-step deep research. The plugin delivers these in two forms, MCP (Model Context Protocol) tools and skills. The listing sums it up in one line: "Exa web search, content fetching, and multi-step research via MCP tools and skills." So it covers finding results, pulling their content, and carrying a research task across several steps.